Who is the token for? A developer at a wedding venue faces that question in Okta while wiring an inquiry-sorting service to the Claude API. Her habit from internal projects is to enter the service's own name as the intended recipient.

For Workload Identity Federation, the recipient is not a free choice. A token's `aud` (audience) claim states whom it is meant for, and Anthropic validates the `aud` of an Okta-issued token against one fixed value, `https://api.anthropic.com`. She sets the audience of her Okta custom authorization server to exactly that URL, so the access tokens it issues carry the claim.

The same URL appears on the Anthropic side. Anthropic's example federation rule for Okta puts it in `match.audience`, beside the service app's Client ID:

```json
"match": {
  "subject_prefix": "0oa1b2c3d4e5f6g7h8i9",
  "audience": "https://api.anthropic.com"
}
```